Choosing where Anthropic's investigation requests and message copies land is a single selection: the bucket set under **Safety Case and Transcript storage** becomes the Case bucket. Both file types, known as Safety Cases and Transcripts, belong to Enterprise Frontier Safeguards on Claude Platform. That feature is still in beta, and you use it under the agreement you have with Anthropic. Examples of such an agreement include the Internal use only terms, the Service Specific Terms and the Commercial Terms of Service.